# Why SDK refresh cannot shorten an Azure managed identity token

A developer using Workload Identity Federation with the Anthropic Python SDK might expect frequent refreshes to keep every token young. The client setup seems to suggest it:

```python
import os

import anthropic
from anthropic import WorkloadIdentityCredentials

# fetch_entra_token: your function returning the Microsoft Entra token
client = anthropic.Anthropic(
    credentials=WorkloadIdentityCredentials(
        identity_token_provider=fetch_entra_token,
        federation_rule_id=os.environ["ANTHROPIC_FEDERATION_RULE_ID"],
        organization_id=os.environ["ANTHROPIC_ORGANIZATION_ID"],
        service_account_id=os.environ["ANTHROPIC_SERVICE_ACCOUNT_ID"],
        workspace_id=os.environ.get("ANTHROPIC_WORKSPACE_ID"),
    ),
)
message = client.messages.create(
    model="claude-opus-5-6",
    max_tokens=1024,
    messages=[{"role": "user", "content": "Hello from Azure"}],
)
```

`WorkloadIdentityCredentials` receives the function itself, uncalled, along with four IDs read from the environment. What the SDK refreshes is the Anthropic access token, whose lifetime comes from `token_lifetime_seconds` on the federation rule (`600` in the Azure example).

The Microsoft Entra token follows Azure's schedule. A managed identity token can span up to 24 hours from `iat` to `exp`. Azure caches the token for each resource over that window, and an early refresh cannot be forced.

Anthropic checks the incoming token against another setting, the federation issuer's `max_jwt_lifetime_seconds`, which caps how long-lived an Entra token may be. An issuer at its 1-hour default turns managed identity tokens away, and the exchange fails with `401` `authentication_error` and the opaque message `Authentication failed`. Editing `token_lifetime_seconds` targets the wrong token. The remedy is `max_jwt_lifetime_seconds: 86400` on the issuer.

That remedy has a price: a stolen Entra token remains exchangeable over a longer period. Should a token leak, disable the federation rule.